Seeing `Cannot tell whether the resource exists` from the Anthropic Terraform provider with `platform = "bedrock"` means a read or a delete of a resource was stopped. One cause is an AWS account that doesn't have Claude Managed Agents in the region set by `aws_region`. The other is a `workspace_id` naming an Amazon Bedrock project that doesn't exist. Terraform keeps the resource in state whichever cause applies.